**Which MCP extensions were marked Stable and which Beta?**

An implementer who wants to know how settled a Model Context Protocol (MCP) extension is can look at the directory its specification lives in. A specification under `specification/beta/` is Beta, and that stage was assigned to `ext-skills`, `ext-tasks` and `ext-server-card`. One under `specification/stable/` is Stable, the stage given to `ext-apps` and `ext-auth`. All five repositories kept their names. This classification came from SEP-3392 (Extension Lifecycle), a process SEP created 2026-09-25 that has reached Final status.